Nadia's inventory agent shows interface panels supplied by MCP servers. A vendor's panel loads fine, but requests fail for an `https://` address and for a server she defined inside her own application.

Both failures follow the rules of `readMcpResource()` in the TypeScript Agent SDK (v0.3.280 or later, when the init message's `capabilities` include `mcp_read_resource_v1`). The method takes the server name exactly as `mcpServerStatus()` reports it, plus a `ui://` URI, such as the `ui.resourceUri` that a tool declares in its `_meta`. It rejects in three cases: the URI uses any scheme other than `ui://`, the server is an SDK MCP server that her application hosts itself, or the server isn't connected.

Nadia should therefore request only `ui://` URIs from connected servers she doesn't host through the SDK, and render the returned untrusted HTML in a sandbox.